**No quality checks yet? Work on history edits can still go on**

Projects with nothing that scores their model calls still have a usable number: how many `thinking` blocks get dropped when edited history is replayed on a Claude model with preserved thinking, like Claude Opus 5.5. Proposals that simply eliminate an edit to earlier turns are safe as well. The absence of an eval should be stated prominently, but it does not halt a preserved-thinking migration. Only replacing compaction, dropping reasoning at a boundary, or altering what Claude is told or trusts calls for building a minimal eval.